**New here. People keep saying "directory" versus "custom" connector when talking about iframes in MCP Apps. What's the difference, and why does it matter?**

A directory connector has a listing in the Connectors Directory. A custom connector is one that a user adds to Claude by URL. The distinction matters because Claude applies different rules to each when deciding whether an embedded site (a website your MCP App loads in an `<iframe>` in its view) may load.

For embedded sites, being added by URL is only half of the test. A connector counts as custom when a user added it by URL and its address also matches no directory listing. When the address does match a listing, Claude treats the connector as that directory connector.